**Q: Two quick checks on Claude's thinking feature: what is its release status, and is it eligible for ZDR?**

The status is stable. Thinking, the work that Claude does before it answers, is also eligible for zero data retention (ZDR). That eligibility comes with a qualification: restrictions apply to Covered Models. Don't read "eligible" as unconditional for every model that supports thinking. Check whether the model you plan to call is a Covered Model, and review the restrictions if it is.